**Questions and answers: Claude for Legal for law schools and legal ops**

These answers concern Claude for Legal, the plugin collection in Anthropic's GitHub repository anthropics/claude-for-legal, and follow its QUICKSTART.md.

**Which plugin does a law school clinic supervisor use?**
The plugin is `legal-clinic`, and the first command is:

```
/legal-clinic:cold-start-interview
```

**Is there a separate plugin for law students?**
Yes. Students install `law-student` and start with `/law-student:cold-start-interview`.

**What does `cold-start-interview` do?**
It runs a plugin's setup, an interview through which the plugin learns the user's playbook. The general form is `/<plugin>:cold-start-interview`, so a privacy lawyer would type `/privacy-legal:cold-start-interview`.

**How long does setup take?**
The quick start takes 2 minutes, and the full version takes 10-15 minutes.

**Can setup be left for later?**
No. It has to come before any other command, and a plugin that replies "Run setup first" is reporting that the interview hasn't been run.

**What should legal ops staff install?**
Legal ops staff, and anyone looking for skills, install `legal-builder-hub`. Their first command is:

```
/legal-builder-hub:registry-browser
```

**What if an installed plugin doesn't cover the task at hand?**
QUICKSTART.md offers two options. One is a command for finding a better match:

```
/legal-builder-hub:related-skills-surfacer
```

The other is to open the plugin's own README and read the part titled "What this plugin does not do."